What should an e-learning platform's grading agent tell Claude when a pause is over? Sometimes the grades are in, sometimes the timer simply ran out, and sometimes nothing was pending at all.

With async tools on the Claude API, the pause is a call to the wait tool, answered with a `tool_result`. Anthropic recommends wording that tells Claude how the wait ended, although the API doesn't check it. A late result is an output sent afterward for an earlier slow call.

- The message has a late result, running or final: `A result arrived.`
- It has none and a call stays running: `No news. The wait ended after {seconds} seconds.`
- It has none and no call stays running: `No call is running.`

Replace `{seconds}` with the whole seconds that the application held the wait call, or `0` if it answered without holding:

```json
{ "type": "tool_result", "tool_use_id": "toolu_02", "content": "No news. The wait ended after 90 seconds." }
```